A contractor with a GCC High tenant wants staff to reach Google Cloud's Agent Platform from Claude Desktop on 3P using their work accounts. Oren, the platform engineer, finds that the native account picker isn't supported for this tenant type.

For GCC High and DoD tenants, gateway, Amazon Bedrock, and Workforce Identity sign-ins go through the system browser. The keys pair up as follows:

* **Gateway**: `inferenceGatewayOidc` with `inferenceGatewayOidcAuthFlow`
* **Amazon Bedrock**: `inferenceIdpOidc` with `inferenceIdpAuthFlow`
* **Workforce Identity**: `inferenceVertexWorkforceOidc` with `inferenceVertexWorkforceAuthFlow`

In the first key, the `issuer` becomes `https://login.microsoftonline.us/TENANT_ID/v2.0`. The second key is set to `browser` or left unset. Oren uses the Workforce Identity pair and registers the redirect URI `http://127.0.0.1/callback`.

Where a Conditional Access policy requires a compliant or managed device, this browser sign-in satisfies it only when the browser is integrated with device identity.